**Q: A colleague told me there's a cap on how many people we can add to Claude Design in one go. What's the number?**

There are no strict limits on how many users a Team or Enterprise organization can onboard to Claude Design at once, so there's no such number to plan around.

A phased rollout is still recommended to ensure quality and successful adoption. It starts with a few designers setting up the design system, which makes projects reflect your brand. The full design team follows, then product managers and UX researchers, and finally the broader organization. On Enterprise plans, custom roles with the Design capability (under Artifacts) let you phase that access.